**How do I nudge users toward importing old sessions without showing a banner to people who have nothing to import? (Claude Desktop, 3P deployment.)**

Set `claudeAiImport.bannerBehavior` to `detect`. Claude Desktop v1.28929.0 (2026-08-11) added this key for third-party (3P) deployments together with history import, which itself needs `claudeAiImport.enabled` set to `true`. The key controls an optional banner on new tasks that offers the import, and it takes three values:

- `off` is the default, and no banner appears.
- `detect` shows the banner only when earlier sessions are found on the computer.
- `show` displays it to everyone, until the user dismisses it or imports.

With `detect`, users whose computers hold no earlier sessions never see the banner.